**How do I tie a Claude API request to a specific customer of my platform?**

*We resell Claude access and have a user profile for each client company. How do I mark a request as belonging to one of them? Does that work for batches too?*

Send the profile's `id` in the `anthropic-user-profile-id` header. The request is then attributed to the entity that the profile represents, whether that is a company you resell access to or an end-user of your product.

```
anthropic-user-profile-id: uprof_011CZkZCu8hGbp5mYRQgUmz9
```

Batches are covered. Three kinds of request can carry the header: Messages, Message Batches and token counting. The value is the `uprof_...` ID found in the `id` field of the `BetaUserProfile` object, which belongs to the beta user profiles API.